"AI-ready workforce insights" is the tagline of one entry in the Claude marketplace, the one for Hubstaff. Someone who wants Claude to work with Hubstaff data can find that entry at the address claude.com/marketplace/plugins/hubstaff, where an "Add to Claude" link is offered. The entry sits under the marketplace's plugins path and covers Hubstaff's MCP server and its tools.